**Q: Is the GitHub token for mounted code a session-wide setting in Claude Managed Agents, or something narrower? Asking for the Java SDK specifically.**

It's narrower: the token belongs to the individual repository resource. In the Anthropic Java SDK's beta Managed Agents API, you set it with `.authorizationToken("ghp_...")` on the `BetaManagedAgentsGitHubRepositoryResourceParams` that describes the repository being mounted.

```java
BetaManagedAgentsGitHubRepositoryResourceParams.builder()
    .url("https://github.com/org/repo")
    .mountPath("/workspace/repo")
    .authorizationToken("ghp_your_github_token")
    .build();
```

Keep this apart from the vault, which is a credential store attached to the session with `.addVaultId(vault.id())`. The vault holds the GitHub MCP credential, while the repository's token is supplied on the resource itself. A session that mounts two repositories has an `.authorizationToken(...)` call on each of them.